**Review comments on a Claude Code hook plan**

A teammate proposed this mapping of needs to Claude Code hook events (the lifecycle points at which user-defined handlers run):

```text
1. Refresh the environment after Claude runs cd      -> DirectoryAdded
2. React when /add-dir brings in another folder      -> CwdChanged
3. React when package.json changes on disk           -> ConfigChange
4. Log each new worktree, keep default git behavior  -> WorktreeCreate
```

**Lines 1 and 2 are swapped.** `CwdChanged` is the event for a change of working directory, and Claude executing `cd` is the typical case. It is useful for reactive environment management with tools like direnv. `DirectoryAdded` is the event for a working directory being added mid-session, whether through `/add-dir` or through the SDK's `register_repo_root` control request.

**Line 3 should use `FileChanged`.** That event fires when a watched file changes on disk, and its `matcher` field is where you name the filenames to watch. `ConfigChange` serves another purpose: it fires when a configuration file changes during a session.

**Line 4 asks for two things that conflict.** A `WorktreeCreate` hook replaces the default git behavior, so it cannot be treated as a passive log. The event fires for worktrees created with `--worktree`, with `isolation: "worktree"`, or for a background session. If we do adopt it, the plan should also consider `WorktreeRemove`, which fires when a worktree made by a `WorktreeCreate` hook is being removed.